**Worked Example: Reviewing a macOS Session Plan Against the Zoom Plugin's Lifecycle**

The Zoom plugin is a partner-built Claude plugin for planning, building and debugging Zoom integrations, published in Anthropic's knowledge-work-plugins GitHub repository. Its video-sdk skill has a "macOS Lifecycle Workflow" page giving the order of steps for a Zoom Video SDK app on macOS. This example uses that order to review a hypothetical plan.

**The draft plan.** After fetching a token, initializing the SDK and attaching delegates, the app sends its join request and switches on the camera and microphone at the same moment. While connected, it tracks remote participants. When the user leaves, the app exits the session and does nothing further.

**Finding 1: media starts too early.** In the plugin's lifecycle, camera, microphone and share are started after join confirmation. The revised plan holds them back until the join has been confirmed.

**Finding 2: in-session handling is incomplete.** The plugin's step reads "Handle remote participant/media updates and view lifecycle." Tracking participants covers only part of it. The app also has to respond to media updates and manage the lifecycle of its views.

**Finding 3: leaving has no cleanup.** The plugin's last operational step is "Stop media and release resources on leave." The revised plan stops media when the user leaves and cleans up the app's windows along with the SDK resources.

**The revised plan.** The app joins, waits for confirmation and starts media. It then handles remote participant updates, media updates and views until it leaves, when it stops media and releases windows and SDK resources.